A Claude API app can retry a request, regenerate a reply, rewind, restore a checkpoint, branch, or resubmit an edited latest turn without invalidating earlier `thinking` blocks on a preserved-thinking model like Claude Haiku 5.5. The same holds for `cache_control` markers, a reordered `tools` array, and the API's own server-side threshold compaction and context editing. None of these alters the content preceding a block that the check compares, so there is nothing to repair and they stay out of a migration report. Their severity class is tier 0.